`read:analytics` is shared by two reporting APIs, so an Enterprise Admin API key needs no separate scope for each. The Usage and Cost Analytics API provides reports on token usage and cost. The Claude Enterprise Analytics API provides reports on engagement, adoption, cost, and usage. Holding this one read permission lets the key pull reports from either.